`client.messages().create(params)` sends a message request to the Claude API in the Anthropic SDK for Java. It takes a `MessageCreateParams` object, which holds the request parameters, and returns a `Message`. The `client` is an `AnthropicClient`, configured here using the `ANTHROPIC_API_KEY` environment variable:

```java
AnthropicClient client = AnthropicOkHttpClient.fromEnv();

MessageCreateParams params = MessageCreateParams.builder()
    .maxTokens(1024L)
    .addUserMessage("Hello, Claude")
    .model(Model.CLAUDE_OPUS_5_6)
    .build();
Message message = client.messages().create(params);
```